Four terms organize the measured search, which compares latency changes for a Claude API workload on an eval. A "configuration" is one model x effort x thinking combination. A "combination" is a set of changes switched on together. A "pass", also called a "run", executes a set of configurations over the same tasks, interleaved. A "full pass" covers the whole eval, less any tasks that were set aside.